**Q: I looked all over the Cowork admin page for the built-in browser switch and found nothing. Where is it, and is it on out of the box?**

It lives on a different page. The browser built into the Claude Desktop app, which Claude can use in Claude Cowork, is controlled from **Organization settings > Capabilities** (claude.ai/admin-settings/capabilities). On Team plans it's on by default, and owners can turn it off anytime. On Enterprise plans it's also on by default unless you've turned it off. Organizations that have enabled HIPAA are the exception, since the browser doesn't start on for them. Turning it off affects both sides: users can't open the built-in browser, and Claude can't use it.